**Whose privacy Anthropic says it respects**

Respect for the privacy of everyone who engages with its products is a position that Anthropic states publicly. The group it names is broad: "everyone," with engagement with Anthropic's products as the only qualifier. Anthropic makes this declaration in the Claude Help Center, in a brief article answering where people can learn about its privacy practices. Because the declaration is only one sentence long, readers wanting more information are referred onward to Anthropic's Privacy Center.